Which console issues an API key for calling Claude depends on the platform in use. The Claude Console is the place to create a Developer API key, but one offering relies on separate keys of its own that come from the AWS Console. That offering is Claude Platform on AWS. A developer setting up key authentication for it should therefore open the AWS Console to create the key.